**Q: New to this. If I want Claude to point to the documents behind its answer, what do I do, and what does Claude do on its own?**

With Anthropic's Citations feature enabled, your part is to add the source documents to the context window, meaning the input that the model works from, and then query the model. Claude's part is automatic: it cites the claims in its output that are inferred from those sources. Anthropic contrasts this with the earlier practice of writing complex prompts that instructed Claude to include source information. When Anthropic announced Citations on June 23, 2025, this behavior was available for the new Claude 3.5 Sonnet and Claude 3.5 Haiku.